A lecturer in a crowded programming lab cannot look over every shoulder, and she wants to know who is stuck and whether the whole room is missing the same idea. Maieutic, Paula Vásquez-Henríquez's third-place project in Anthropic's Built with Opus 4.7 Claude Code hackathon, gives instructors a live dashboard for this.

The dashboard shows one row per student with a one-sentence cognitive summary, such as "written the spec three times, still hasn't considered empty input." The spec is the plain-language description that a student writes before coding. The lecturer can click on an individual student to monitor that student's specific interactions with Claude. Claude also analyzes the full cohort to identify and surface any misunderstandings shared across the whole class, so that instructors can close that gap.